After wiring up HTTPS for a library-catalog agent, a developer needs two answers: does the new address work from home, and how does the load balancer avoid a server that can't take traffic?

A self-hosted Claude Managed Agents server on Kubernetes has a path for each. To confirm the TLS front end from outside the cluster, call the health path:

```bash
curl -s https://<host>/cma-server/healthz
```

The response is `{"status":"ok"}`.

Readiness uses `/cma-server/readyz`, and whether you configure it depends on routing. A front end that sends traffic to the `cma-server` Service needs no probe of its own, because the Service already routes only to ready servers. A load balancer that reaches the pods directly must probe `/cma-server/readyz` on each pod and skip any pod that returns `503`.